Zapier prioritizes interoperability in its approach to Claude Cowork's plugin and skills architecture, according to Head of Product Marketing Joe Stych. Because the company uses several AI platforms internally, it has organized around Skills (reusable instructions) and MCP Tools as the core units. Skills are stored in local files instead of on Cowork specifically, which allows easy retrieval, modification, and headless use across the organization and across platforms. Zapier also uses Zapier MCP servers, which are client-agnostic and define custom tools the company uses often.